**How should I tidy up after a session budget experiment?**

*I followed the Claude Cookbook notebook "Budgets: cap what a session can spend" and now have a Managed Agents session and environment left over. How does it clean those up?*

The notebook, published July 23, 2026, waits for the session to be idle, then archives the session, then archives the environment. In Python:

```python
from utilities import wait_for_idle_status

BETAS = ["managed-agents-2026-04-01"]

wait_for_idle_status(client, session.id)
client.beta.sessions.archive(session.id, betas=BETAS)
client.beta.environments.archive(env.id, betas=BETAS)
```

In this code, `client` is `anthropic.Anthropic()`, `session` is the budgeted session, and `env` is the environment returned by `client.beta.environments.create`. The `wait_for_idle_status` helper is imported from the notebook's `utilities` module, so that module must be importable where you run the code. Both archive calls pass the Managed Agents beta header.